Editing slides in an existing deck is work for the `pptx` Skill, which also builds presentations and analyzes their content. Formatting text in a Word file calls for `docx`, which creates and edits documents too. A formatted PDF document or report comes from `pdf`, and `xlsx` handles spreadsheets, data analysis and reports with charts. On the Claude API, these IDs go in `container.skills` as the `skill_id`, alongside the code execution tool; Claude Code does not include them. Together they make up Anthropic's pre-built Agent Skills.